**We're stuck on TypeScript 4.9 and Node 18 for now. Are those within the supported range of Anthropic's SDK?**

Neither one is. The Anthropic TypeScript SDK supports TypeScript 5.0 and up, and Node.js 20 LTS or later, counting only versions that haven't reached end of life (non-EOL). Plan both upgrades, then install the package:

```bash
npm install @anthropic-ai/sdk
```

The library works from plain JavaScript as well as TypeScript. If moving to another runtime is on the table, the minimums are Deno v1.28.0, Bun 1.0 and Nitro v2.6. Cloudflare Workers and Vercel Edge Runtime are supported too.